**`EnableAlphaChannelMode` in the Zoom Windows Meeting SDK**

`EnableAlphaChannelMode(true)` turns on alpha channel mode, which supplies a background-removal mask and requires a meeting host with a raw streaming token. It is a method of `IMeetingVideoController`, obtained from `meetingService->GetMeetingVideoController()`. The Zoom plugin's Windows raw capture guide checks `CanEnableAlphaChannelMode()` first and treats `SDKERR_SUCCESS` as success. `IsAlphaChannelModeEnabled()` reports whether the mode is currently on.

```cpp
IMeetingVideoController* videoCtrl = meetingService->GetMeetingVideoController();

if (videoCtrl->CanEnableAlphaChannelMode()) {
    SDKError err = videoCtrl->EnableAlphaChannelMode(true);
    if (err == SDKERR_SUCCESS) {
        std::cout << "[ALPHA] Alpha channel mode enabled" << std::endl;
    }
}

bool isEnabled = videoCtrl->IsAlphaChannelModeEnabled();
```